**One long-lived session needs an extra MCP server. I'm worried that changing it will alter the agent for everybody else on my team. Will it, and can I do it while the session is working?**

The change won't reach your teammates, but you do have to wait for the session to go idle. In Claude Managed Agents (beta), updating `agent.mcp_servers` or `agent.tools` through UpdateSession (`POST /v1/sessions/{session_id}`) is a session-local override. It applies to that one session, not to the saved agent configuration that other sessions reference.

The session must be `idle` for this update, so hold the request until it reaches that state. Editing the saved agent is a different operation, UpdateAgent, at `POST /v1/agents/{agent_id}`.